A developer at a furniture retailer has just finished a test script for a Claude-powered returns assistant. She has 300 customer messages queued and wants to launch the whole batch before lunch, reasoning that any mistakes in the script will show up in the results anyway.

What she built is an eval: a set of inputs, a runner that sends each input through the app, and a grader that scores each output. The step that fits here is a short audit of the runner and grader before the first paid call. It takes minutes and catches most wiring bugs before they cost a full pass.

The minimum audit has four checks. She pushes known-good and known-empty answers through the pipeline, feeds bad answers to any model-based judge, induces an API error to see how it is recorded, and compares the noise floor of a small pilot run with the change she hopes to see.